Tomasz wrote an MCP server in Python that searches his engineering team's internal troubleshooting notes. He wants a simple lock that keeps strangers out, and it doesn't matter to him which teammate runs a search.

An API key fits. It is a long password for the MCP server, and Tomasz generates it once, for example with Python's `secrets.token_urlsafe()` function:

```python
import secrets
print(secrets.token_urlsafe())
```

He stores the result where the MCP server can read it. Whoever sets up the server in the Claude app or Claude Code enters that same key, and Claude sends it with every request. Claude doesn't check the key, so Tomasz's code must compare it with the stored copy each time. The key blocks outsiders but shouldn't be relied on to identify a person.